**I added `create_subagents` to my tools list. Doesn't the Claude API spawn the helpers for me once Claude calls it?**

No. In the async subagents pattern of the Claude Cookbook recipe "Async multi-agent orchestration" (June 2026), these tools are implemented in your own Python code. The definition describes the tool to Claude, and a handler does the work. The recipe connects names to handlers with the `extra_dispatch` argument of its `run_agent` function when starting the lead agent:

```python
extra_dispatch={
    "create_subagents": _create,
    "get_status": _status,
    "kill_subagents": _kill,
}
```

Each key is a tool name and each value is an async function defined inside `run_spawn_lead`. `_create` starts helpers as asyncio tasks, `_status` lists each helper's state, and `_kill` cancels the helpers named in `subagent_ids`.